**Recognizing work that deserves its own Cowork workspace**

Three situations point a Claude Cowork user toward the same feature. An account manager repeatedly prepares meetings, writes follow-ups and drafts reviews for one client. An analyst produces a monthly report or quarterly review and wants each round, opened as a fresh conversation, to draw on the previous one. A team lead running a redesign, migration or program rollout wants its briefs, decisions and status updates together until the work ships. Each of these streams is a good match for a project.